**Bar practice that accounts for jurisdiction**

Bar candidates need to tell the majority or UBE (Uniform Bar Examination) rule apart from their own state's rule. Anthropic's claude-for-legal Law Student Plugin has a skill that flags this distinction while generating practice questions on a chosen subject. Those questions can be essays or MBE (Multistate Bar Examination) items, and they take account of whether the exam is UBE, NextGen or state-specific. A student calls the skill by typing `/law-student:bar-prep-questions [subject]`.